Forgetting a result and writing an introduction above the results look like different bugs, but the Claude Messages API reports them identically. After a response that mixes client tool calls with a waiting server tool, the user message needs one `tool_result` per client `tool_use` block and no other content. Skip a block or lead with text, and the request fails with a 400 `invalid_request_error` containing `` `tool_use` ids were found without `tool_result` blocks immediately after ``.